A Claude Enterprise MCP tunnel can have a wrong domain, a wrong certificate, or no current connection even though its tunnel client logged a successful authentication. Testing with a tool call is the follow-up, and it applies once the MCP server has a connector. The log text that leaves those three questions open is `relay authenticated`.